A graphic designer at a small agency had Claude open on her Mac all morning while the IT team pushed a new version to it. After lunch, the window showed **Claude keeps crashing**, and she was about to click **Reload** and then reinstall everything.

The right button is **Restart Claude**. On macOS, Claude Desktop on third-party (3P) can display this screen when a new version is installed while the app is still running. Clicking **Restart Claude**, not **Reload**, reopens the app on the new version.

The screen also suggests a reinstall and a **Disable Hardware Acceleration** step. She should leave both alone at first. They are worth trying only if **Claude keeps crashing** appears again after she has clicked **Restart Claude**.